**Decision guide: judging a configuration in a measured Claude latency search**

In a measured latency search, changes to a Claude workload are compared on an eval. A configuration is a combination of model, effort and thinking, the baseline is the current setup, and noise is the gap between two runs of that same setup. The rules below are written down before comparisons start.

**Is the configuration far below the quality bar in the quick first pass?** The rule that defines a difference in seconds names the test for comparing two versions, and it also fixes two things for this quick pass: the subset of tasks, and the margin under the bar that drops a configuration. The quality noise plus a few points is one possible margin. A configuration that falls below the bar by that margin is out.

**Is its quality close to the bar?** A point estimate within the noise earns one more pass, whether it sits slightly over or slightly under. Should it stay within the noise, the verdict is "undecided".

**Is its cost close to the limit?** Apply the per-task cost limit to the whole configuration. A cost within the noise of the limit is treated as inside it. The phrase "no more than today's cost" gets the same reading.

**Are two configurations equally fast?** If the test for seconds cannot separate them, they are tied. Prefer the one with higher quality. If that does not settle it, take the lower cost, and after that the one with fewer changes from the baseline.